**Session** and **Threads** are the two Inspector tabs that report cost in the Console session viewer for Claude Managed Agents (Developers and Admins only). The Inspector is a side panel toggled with `d`, and its other three tabs are Events, Tools and Resources. Session places a chart of cumulative cost versus the budget alongside details and metadata. Threads breaks cost down per thread. A Managed Agents budget's amount is expressed in cents, so "500" is $5.